Someone who holds AWS credentials (an access key ID, a secret access key and a session token) and wants a skill version's zip archive signs the request with SigV4, the AWS signing scheme that curl applies with `--aws-sigv4`:

```bash
curl https://aws-external-anthropic.$AWS_REGION.api.aws/v1/skills/$SKILL_ID/versions/$VERSION/content \
    -H 'anthropic-version: 2026-10-21' \
    --aws-sigv4 "aws:amz:$AWS_REGION:aws-external-anthropic" \
    --user "$AWS_ACCESS_KEY_ID:$AWS_SECRET_ACCESS_KEY" \
    -H "x-amz-security-token: $AWS_SESSION_TOKEN" \
    -H "anthropic-workspace-id: $ANTHROPIC_AWS_WORKSPACE_ID"
```

The region appears in both the host and the signing string. This is the Claude Platform on AWS form of Download Skill Version Content, a beta endpoint.